Under the single-agent-loop-kit's Baseline step, a team is not required to give up a results format it already likes. It keeps that format and writes a small adapter that emits the kit's result rows. To see which fields `compare.py` reads, run:

```
python3 <skill folder>/scripts/compare.py --help
```